**Dynamic Client Registration (DCR) with Claude**

Dynamic Client Registration, or DCR, is the mechanism Claude can use to register itself with the authorization server behind an MCP (Model Context Protocol) server that uses OAuth. Through it, Claude obtains a client identity on its own. DCR isn't the only route: if the server doesn't support it, the developer has other ways to give Claude an OAuth client identity.